**Writing friendly error hints for stored logins**

When a call is refused, a developer on a sailing-club booking assistant wants the admin screen to name the access that was missing. She starts with the calls that manage saved logins.

On Claude Models on Google Cloud (Anthropic managed), those logins are credentials, and a vault is the resource that holds them. Google Cloud IAM returns HTTP 403 when the caller lacks a route's permission. Vaults have seven: `vaults.create`, `vaults.get`, `vaults.list`, `vaults.update`, `vaults.archive`, `vaults.delete` and `vaults.verify`.

Only four of them authorize routes under `/v1/vaults/{vault_id}/credentials`, so her credential hints need four entries:

| Credential action | Permission |
| --- | --- |
| Read or list | `vaults.get` |
| Create, change or delete | `vaults.update` |
| Archive | `vaults.archive` |
| Check a stored MCP OAuth credential | `vaults.verify` |

`roles/claude.viewer` holds `vaults.get` and `vaults.list`. The other five need `roles/claude.user` or `roles/claude.admin`.